A freelance video editor has two contracts that he wants Claude to review. One client shared a Google Doc, and the link is already on his clipboard. The other client emailed a file, which is now in his downloads folder. Hunting through Drive folders for either one seems like a detour.

Browsing Google Drive with the (+) button in Claude's chat bar, after enabling the Google Drive integration, is only one way to hand over a contract. Claude offers two alternatives:

- Paste the Google Doc link in the prompt.
- Drag and drop the file into the chat box area.

For the shared document, the editor pastes the link directly into his message. For the emailed contract, he drags the file from his folder into the chat box. In both cases he also describes his business and the terms that concern him.